User-defined tools in the Claude API are tools that the developer describes with a name, a description and a JSON Schema, and that the developer's own application runs. Claude's decision to use one shows up in the response as a `tool_use` block. That block leaves the application with three required steps, in order. It executes the tool with the input Claude provided, it sends the result back in a `tool_result` message, and it continues the conversation so that Claude can work with what the tool returned.